**The `prefix_binding_mismatch` reason**

`prefix_binding_mismatch` is the `reason` on an `input_transformations` entry for a thinking block that failed the prefix check and still reached Claude. The entry's `type` is `thinking_mismatch_allowed`, and its `path` locates the block. Every such block has a separate entry. The array appears in Claude API responses with the beta header `thinking-binding-controls-2026-08-01`; these entries arise with `prefix_mismatch_behavior` unset on models such as Claude Haiku 5.5.

```json
{
  "type": "thinking_mismatch_allowed",
  "path": "messages.1.content.0",
  "reason": "prefix_binding_mismatch"
}
```